Staff at a design studio often ask Claude for "a room tomorrow at 2" without saying how many people are coming. Henrik, who builds the studio's MCP server, wants the day and hour to be mandatory and the headcount to be optional.

The MCP Python SDK (version 2) decides this from default values in the function signature. With `find_available_rooms(day: date, hour: int, people: int = 1)`, the generated input schema, which lists the inputs Claude can send, contains:

```json
"properties": {
  "day": {"type": "string", "format": "date"},
  "hour": {"type": "integer"},
  "people": {"type": "integer", "default": 1}
},
"required": ["day", "hour"]
```

Because `day` and `hour` have no default value, they appear in the `required` array and Claude must always send them. The `people` parameter has a default, so Claude can leave it out, and it then takes the value 1.